Donations can be made by AI assistants or referred by them, and Fundraise Up says an organization can follow both kinds from within an AI chat. Fundraise Up also says that users can measure what its AI features contribute. Both abilities are claimed in the Claude marketplace listing for the plugin named Fundraise Up for Organizations.